# Plan review: a metadata-only rollout for Cowork monitoring

An administrator on a Team plan proposed this for Cowork's OpenTelemetry export: "Push `otlpContentCapture` set to `[]` to all laptops. That makes every event metadata only." The review follows.

**What the plan gets right.** The `otlpContentCapture` key lists the content categories a device exports. Deployed with the value `[]`, it leaves Cowork sessions that run on that device with no content in their events.

**Gap 1: the organization-level selection.** Metadata-only export takes three measures used together, and the key is just one. Where the organization's settings show the **Content capture** checkboxes, an empty selection should be saved as well. In **Organization settings > Data and privacy**, clear all the checkboxes and save, or click **Save with none selected** when no selection is saved. New chats, and new Cowork sessions that follow the checkboxes, then carry no content. Some sessions, such as cloud sessions started on the web or in the mobile app, follow only the checkboxes.

**Gap 2: Claude Desktop versions.** The third measure is keeping each device on 1.26832.0 or later, which follows the key and the checkboxes alike. Releases before 1.15962.0 disregard both and can send content, so `[]` does nothing on them.

**Gap 3: work in progress.** Chats and sessions that started before the empty selection was saved can carry content for longer. A chat or cloud session picks up the save only after it next stops running.

**Verdict.** Revise the plan to include the empty selection and the version minimum alongside the key.